**Q: `passWord` in `ZoomMtg.join()` has to be a typo. I'll write `password` like I did with the embedded client, okay?**

Keep the capital W. In the Zoom Meeting SDK for Web, the two views spell this option differently: Component View's `client.join()` uses `password`, while Client View, the full-page UI, uses `passWord` in `ZoomMtg.join()`. The other Client View join options in the Zoom plugin's web reference, in Anthropic's knowledge-work-plugins repository, are `meetingNumber`, `userName`, `signature` (obtained from the auth endpoint), `userEmail`, and the `success` and `error` callbacks.

```javascript
ZoomMtg.join({
  meetingNumber: '123456789',
  userName: 'User Name',
  signature: signature, // From auth endpoint
  userEmail: 'user@example.com',
  passWord: 'meeting-password',
  success: (res) => console.log('Joined meeting'),
  error: (err) => console.error('Join error:', err)
});
```